# Errors on the Claude Platform OAuth redirect

Claude Platform OAuth, a beta service, lets a customer approve a connection to your app on a page hosted at `auth.claude.com`. The redirect URI is the address, registered on your app, where the browser returns afterward. When authorization fails, the error reaches that address as four query parameters: `error`, `error_description`, `state`, and `iss`. The error values come from OAuth 2.0 (RFC 6749), with one exception, `user_profile_already_linked`.

A callback handler needs a branch for each of three values.

**`access_denied`** has two causes. The person declined the request, or the person isn't able to approve it.

**`server_error`** reports that `auth.claude.com` failed while processing the request. The right response is to ask the person to try again.

**`user_profile_already_linked`** reports a conflict with an existing link, and the conflict can run in either direction. The customer's Claude organization may already be linked to your app through another user profile, or the user profile may already be linked to your app through another organization. The same value can appear later, from the token endpoint, if the profile or organization was linked another way after the approval and before your code exchange.

One failure never arrives at the callback. A pushed authorization request (PAR) is the step in which your back end sends the authorization parameters ahead of time and receives a `request_uri`, which lasts 10 minutes and works once. If that `request_uri` has expired or has been used, `auth.claude.com` shows its own error page and leaves the browser there. Your handler receives no query parameters to read, and the flow has to begin again with a new pushed authorization request.